A podcast network generates show notes with Claude from a PHP job. The quick test script needs only to say which assistant to run, while the production job should also state exactly which revision of that assistant it means. The developer has been tracking revisions by hand in the titles of runs.

Claude Managed Agents covers both cases through the `agent` argument of `$client->beta->sessions->create`. An agent is a reusable, versioned configuration, and a session is one run against it. In the PHP SDK the argument accepts the plain ID or a typed object that carries the version along with the ID.

```php
// Plain ID
agent: $agent->id,

// ID and version
agent: BetaManagedAgentsAgentParams::with(id: $agent->id, version: $agent->version),
```

The `::with()` form as written here targets PHP SDK 1.0.0 or newer, since earlier versions require a `type:` argument on most `::with()` calls. Either way, the agent must already exist.